**A checklist for a cache that never hits**

A miss on every single request, in a Claude API conversation that uses tools and prompt caching, usually points to a setting that differs from one request to the next. Ask whether thinking is configured identically each time and whether the effort level stays the same; both should be fixed for the cached conversation's whole life. Ask too whether the tool selection setting shifts, which is solved by stabilizing it or by moving the `cache_control` breakpoint before the variation point. The settings to compare are the thinking configuration, `output_config.effort` and `tool_choice`.